**Zero data retention with Claude Fable models**

Zero data retention (ZDR) is offered as an option with Claude Fable 5.2, Claude Fable 5.1, and Claude Fable 5 to eligible customers for their own internal business applications. The arrangement is available for a limited time. Anthropic intends it as a transition to Enterprise Frontier Safeguards (EFS), which combines automated safety monitoring with the option of keeping retained monitoring data in customer-controlled cloud infrastructure. The standard policies for these three models retain prompts and completions for at least 30 days by default. Anthropic may modify or withdraw the ZDR arrangement.